**Givebutter app for Claude: tools**

The Givebutter app for Claude, which connects a nonprofit's Givebutter fundraising account to Claude, provides five tools. Its Claude marketplace listing names them as follows:

```
givebutter_help_center
givebutter_load_entity_context
givebutter_query
givebutter_who_am_i
givebutter_widget_helper
```

Each name begins with the prefix `givebutter_`. Givebutter, the fundraising and donor management platform, builds and maintains the app that supplies these tools.